**Q: We built on the old `cma-mcp` example from claude-cookbooks. I assume the move to claude-quickstarts changed the tools too, and we'll have to relearn them?**

No. The Managed Agents MCP server's nine tools and both of its transports, the stdio server and the HTTP server, work the same way as before. What differs is setup, in five places:

1. The directory is now `mcp-server-typescript`.
2. The bearer token variable is `MANAGED_AGENTS_MCP_TOKEN`, with a minimum of 32 characters for the HTTP server to start.
3. The HTTP server binds `127.0.0.1` by default.
4. `ALLOWED_AGENT_IDS` is a new variable that can limit the server to listed agents.
5. The environment is defined in `environment.yaml` and created with the `ant` CLI.